Hana, a data analyst, uploads a spreadsheet export at the start of a long Claude Code session and works with it all afternoon. After the conversation is compacted, she sees that the file is not attached again the way it used to be, and she starts re-uploading it by hand each time.

She can drop that habit. Claude Code 2.1.333 (November 30, 2026) changed compaction so that three kinds of material are no longer re-attached afterwards: uploaded files, downloads and saved tool results. They are still within reach, because Claude can read them again when it needs them. On that version, Hana continues the analysis after a compaction and lets Claude go back to the export when a question calls for it.